Priyanka's script emails each project's creator a yearly reminder to tidy up old work. It crashes partway through with an error about reading an address from an empty value, always on the same few Claude projects.

In the response of the Compliance API's List projects endpoint, `GET /v1/compliance/apps/projects`, creator information lives in each project's `user` object:

```json
"user": {
  "id": "user_xyz456",
  "email_address": "user@example.com"
}
```

Here `id` is the creator's tagged user ID and `email_address` is that person's email. The whole object can be null in two cases: the creator's account has been deleted, or the creator is no longer a member of an organization that the key may read. Priyanka adds a check for a null `user` and routes those projects to a separate list for manual follow-up.